A private equity fund receives a stream of CIMs (confidential information memorandums), teasers and broker materials, and each one has to be measured against the fund's investment criteria. Anthropic's anthropics/financial-services repository on GitHub includes a skill for doing that quickly: it pulls out the key deal metrics, applies a pass/fail framework to them, and condenses the result into a screening memo of one page. The skill is named `deal-screening` and ships in the repository's private-equity vertical plugin.